**IP allowlists need both address families**

An organization that runs Claude Desktop with an IP allowlist should list its IPv6 ranges as well as its IPv4 ranges. The reason is a change to how sessions connect, made on 2026-12-15 in v19.28495.1. Sessions started to alternate between the two kinds of address, in most cases trying IPv6 before IPv4. This technique is described in RFC 8305 and is called Happy Eyeballs.